# Four small edits that break a Claude async tool loop

Each edit below looks harmless in Anthropic's Python tutorial loop for async tools on the Claude Messages API, which needs a model that supports async tools. In that loop, slow calls run in the background, and *holding* a `wait` call means delaying its answer.

**Edit 1: `all` becomes `any`.** The original line is:

```python
if all(call.name == "wait" for call in calls):
```

With `any`, a response that calls `wait` and `list_packages` would be held, and the package list would arrive late. The original keeps the limit at 0 for mixed responses, so every call is answered at once.

**Edit 2: `limit = timeout` replaces the `min`.**

```python
timeout = call.input.get("timeout_seconds")
if isinstance(timeout, int):
    limit = min(limit, timeout)
```

Claude's `timeout_seconds` input may shorten a hold but never stretch it past `MAX_WAIT_SECONDS`, and among several wait calls the lowest integer applies. Plain assignment loses both properties.

**Edit 3: the emptiness check disappears.**

```python
def add_response(content: list[ContentBlock]) -> None:
    if content:
        messages.append({"role": "assistant", "content": content})
        last_results.clear()
```

An empty response must stay out of the history, and `last_results`, the record of the latest results message, must survive it. The loop goes on, and the next results replace that message with a merged one. Without the check, an empty `assistant` message would be stored.

**Edit 4: cleanup appends its own `user` message.** The loop can stop before storing a response, either after an error or after a response that stopped early. The history then ends with tool results, and the `failed` results that end the running calls belong in that same message. Passing them to `add_results` merges them there, whereas a direct append would create a second results message.